External dependencies are a distinct security concern for Agent Skills, the packages of instructions and code that extend Claude. When a Skill fetches data from an external URL, the fetched content might contain malicious instructions, which makes such Skills particularly risky. The concern is not limited to Skills from unknown authors. A trustworthy Skill can also be compromised if the external resources it relies on change over time, so a Skill's own files being sound does not settle whether its outside sources are.